**Checking that an agent's memory or tool is connected inside an eval**

*Our eval score depends on the Claude agent saving notes to a memory store and using them later. It all runs without errors, so can I just trust the numbers?*

Probe the mechanism first. Whatever the score depends on, whether a memory store the agent writes to, a tool it should call or a file it should read, needs a one-off test showing that it takes effect end to end. For your memory store, write a value and read it back through the same path the eval uses. For a tool, confirm that it actually appears in the agent's tool list. Do this before you trust any score and before the first round of tuning against the eval.